Thousands of hobby writers use Amara's story app, and all of their traffic reaches Claude through her backend. She wants each request labeled with the person behind it, and her first draft puts the writer's email address in the label.

The right place in the Claude Messages API (`POST /v1/messages`) is the optional `metadata.user_id` field, an external identifier for the user associated with the request. Anthropic may use this ID to help detect abuse. An email address does not belong there: the value should be a UUID, a hash value or another opaque identifier, and it must not include identifying information such as a name, email address or phone number. The maximum length is 512 characters. Amara switches to the random UUID that her database already assigns to each account:

```json
{"metadata": {"user_id": "7c9e6679-7425-40de-944b-e07fc1f90ae7"}}
```